Suppose a Python application knows the model ID `claude-opus-4-8` and wants to show a friendly label for it. The label, `"Claude Opus 4.8"`, is part of the metadata that the Claude Models API keeps for that model, alongside the ID itself. One call in the Anthropic Python SDK looks up a single model and returns both values, and that call is `client.models.retrieve`:

```python
m = client.models.retrieve("claude-opus-4-8")
print(m.display_name)   # Claude Opus 4.8
print(m.id)             # claude-opus-4-8
```